In Claude Managed Agents (beta), `api.anthropic.com` is the host that a cloud environment's `allowed_hosts` list must cover before code in a `limited` sandbox can call the Claude API. A `limited` sandbox is one whose outbound network access is restricted to permitted hosts. Reaching the host does not guarantee success: the API rejects some calls from these sandboxes, based on what the call does and on which organization owns the key. Fewer calls are rejected before December 14, 2026.